A small nonprofit caps its spending on a Claude Managed Agents (beta) session that sorts through volunteer survey responses. The session hits the cap and pauses. Afterwards the log shows that the sorting job ended, yet the agent says nothing, and the developer's script keeps waiting.

The sorting job is a dynamic workflow run, multi-piece work that the agent starts inside its session. Ordinarily `workflow_run.status_ended` is followed by an agent turn on the run's ending notice, a message from the server that isn't an event on the stream. A run that ends while the session is paused at its budget is different: the agent's turn comes only after the client raises or removes the budget.

The script therefore needs its own handling for a `session.status_idle` with `budget_reached`. It can raise the budget, whose amount is in cents ("500" is $5), or remove it, and then wait for the agent's turn.